**Added one more origin to `frameDomains`. Now my custom connector's MCP App doesn't open at all, and Claude shows a message instead. Why?**

Claude runs its own check on the origins that a custom connector (one added to Claude by URL) declares for embedded websites. When the origins don't pass, the view, which is the rendered instance of your app's UI, doesn't open, and Claude puts a message in its place. A single refused origin is enough to stop the whole view. Delete that origin from `frameDomains`.

Hosts that Claude refuses in any form include Anthropic's own domains, IP addresses and private-network names such as `app.internal`. Note also that embedded sites for custom connectors are available to a limited set of organizations, and not in every conversation.